The Google endpoint that receives a request to Claude on Google Cloud's Agent Platform decides its region for Google-managed project data controls (beta), where keys and buckets are set per region. A request to the `asia-southeast1` regional endpoint falls under `sg`. One sent to the global endpoint counts as `global`, no matter where Google serves it. The EU multi-region endpoint and regional endpoints of `europe-` locations map to `eu`, while the US multi-region endpoint and regional endpoints of `us-` locations map to `us`. More regions may be added by Anthropic.